**The new look in the Claude Code VS Code extension: 2.1.334 additions**

The new look of the Claude Code extension for VS Code gained several controls in version 2.1.334 (December 1, 2026). Queued messages got Remove, Edit and Send now. Replies that failed on a server error, overload or lost connection got a Try again button. Text selected in a reply got Quote and Side question. Mermaid diagrams began appearing in Claude's replies, and the command menu got "Turn off new look…".